**Design note: a web research assistant on Claude Sonnet 4.6**

*Goal.* Answer everyday research questions from live web pages through the Claude API while keeping token spend low.

*Model.* We chose Claude Sonnet 4.6, released February 17, 2026 as a balanced model that pairs speed with intelligence for everyday tasks. Its agentic search performance is improved and it uses fewer tokens in that work, which matches our workload. It supports extended thinking, and it offers a 1M token context window that was in beta on launch day.

*Tools.* The assistant uses the web search tool to find pages and the web fetch tool to retrieve them. Both tools gained dynamic filtering on February 17, 2026. With dynamic filtering, code execution runs over the results and filters them before anything enters the context window. The benefits are better performance and a lower token cost.

*Cost of code execution.* Filtering depends on sandboxed code execution, so we checked whether it adds a charge. Since February 17, 2026, code execution on the API is free when it is used with web search or web fetch. Standalone use, without either web tool, has its own pricing. If we later add a feature that only runs code, we need to budget for it separately.

*Headers.* None of the three tools needs a beta header. The requirement ended on February 17, 2026 for web search, web fetch and code execution, and also for programmatic tool calling, the tool search tool, tool use examples and the memory tool, which leaves those available for later versions without header changes.